**Q: Do session budgets on Claude Managed Agents depend on the model cooperating? We mix several models, and our deployment launches lots of sessions.**

They don't rely on the model. A session budget, the dollar cap on one session's list cost, is a hard stop on spend that the platform enforces, and it works on any model that has a list price. For deployments, the same budget is applied to each session the deployment starts, so it limits sessions individually rather than capping their total. A budget of "500" (amounts are in cents, so $5) across ten sessions allows about $5 for each. Keep a workspace spend limit as the final backstop.